**Getting the creator's email address from a self-hosted session token**

An email address is not guaranteed in the tokens that Claude Code sessions present from self-hosted environments (Team and Enterprise plans, public beta). It appears only if one was recorded when the session was created, and sessions created by the organization's service identity omit it. Lookups and access decisions belong on the creator's subject, `act.sub`. When your service does want an address and the JWT from `CLAUDE_CODE_SESSION_ACCESS_TOKEN` includes one, the field to read is `act.email`.